**The Overview pane in a Claude Code project**

A Claude Code project is one ongoing conversation in which Claude starts a thread for each task you send and runs the threads in parallel. Projects are in public beta on Pro, Max, Ultra, Team, and Enterprise plans. The Overview pane, which sits beside the conversation, is where you keep track of those threads.

The pane is already open the first time you open a new project. If you close it, the side panel button at the top right of the project brings it back. While the pane is closed, a dot on that button means a thread is waiting on you.

The **Threads** tab sorts threads into six groups by state:

| Group | Meaning |
| :- | :- |
| **Ready for review** | The thread's pull request is open and awaiting review |
| **Waiting on you** | The thread needs your reply or approval, or it failed |
| **Working** | The thread is still running |
| **Landing** | The pull request is queued to merge, or approved with auto-merge on |
| **Idle** | The thread finished and isn't waiting on anything |
| **Resolved** | The thread is marked done |

A thread reaches **Resolved** in one of three ways. You can mark it done from the thread's menu. Claude can mark it done once you have taken the last step, such as merging its pull request. It also resolves automatically after a week with no activity. The same menu reopens it.

Two other views share the pane. The **Context** tab, next to **Threads**, contains the files and folders you added and the files that threads produced. **Scheduled tasks**, chosen from the **+** after the tabs, shows the cloud scheduled tasks Claude set up from this project.